An analyst at a venture fund is writing a memo on security startups and needs growth numbers for the company behind the Recon Agent, an autonomous cyber investigator built on Claude. That company is Outtake, founded in 2023, and Anthropic's profile of it from July 22, 2026 gives three figures.

Outtake grew annual recurring revenue 6x year-over-year. Its customer base grew more than 10x year-over-year. It also scanned 20M+ potential cyberattacks in 2025 alone.

The memo should keep the wording precise. The customer figure is "more than 10x," while the revenue figure is 6x. The 20M+ count refers to potential cyberattacks that were scanned, and it covers the single year 2025. The analyst can attribute all three numbers to the article "How Outtake built a cyber investigator on Claude."